# Questions and answers: `anthropic_beta_rbac_roles`

**What is it, and where does it come from?**
`anthropic_beta_rbac_roles` is a data source included in the Anthropic Terraform provider, whose source address is `anthropics/anthropic`. The provider is beta pre-release software in public beta. The data source returns RBAC (role-based access control) Roles.

**Where do the roles appear?**
They appear in `items`, an attribute list that is read-only. Each entry stands for one RBAC Role.

**What does an entry contain?**
An entry has five attributes, all of them read-only: `created_at`, `display_name`, `id`, `source` and `updated_at`.

**How can I tell when a role was created or last updated?**
Read `created_at` for the time of creation and `updated_at` for the time of the most recent update. Both are strings that hold an RFC 3339 datetime.

**Which roles can an organization's administrators change or delete?**
According to the provider's documentation, administrators can change and delete a `custom` RBAC Role. They can do neither to a `built_in` RBAC Role. The names `built_in` and `custom` are the two attributes nested under an entry's `source`.

**Who provisions a `built_in` role?**
Anthropic does. The documentation puts it this way: "Anthropic provisions the RBAC Role, and the organization's administrators cannot change or delete it."

**Does it matter which address the provider is installed from?**
Yes. `anthropics/anthropic` is the only official source address. A provider runs with access to your Anthropic credentials, and one installed from any other address could read them.